An application that streams Claude Messages API responses and uses tools may want less delay in receiving the JSON input of each tool call. Claude Platform can send that JSON without first buffering it on the server, which lowers latency. A developer with this need should look at the feature named fine-grained tool streaming.